Hashing the whole response object seemed like the obvious move to a developer at a podcast hosting company who wanted to confirm that records of Anthropic's access had not been altered. The hashes never matched.

The Access Transparency transparency log (beta, for eligible customers) is a signed, append-only record read through the Compliance API, and it does not hash raw responses. Each event becomes a leaf entry with two parts: one schema-version byte, then canonical JSON in the RFC 8785 form (JSON Canonicalization Scheme). That JSON holds only the fields of the leaf's version, which is a fixed set where every field is either required or optional. The values come from the event exactly as the Activity Feed (`GET /v1/compliance/activities`) serves it. The developer should select the version's fields, canonicalize them, and put the version byte in front before hashing.